**Running an MCP tool and reading a successful result**

When a Model Context Protocol (MCP) 2026-07-28 server finishes running a weather tool for New York, its example reply marks the result complete, lists the output in `content` and reports no error:

```json
{
  "jsonrpc": "2.0",
  "id": 2,
  "result": {
    "resultType": "complete",
    "content": [
      {
        "type": "text",
        "text": "Current weather in New York:\nTemperature: 72°F\nConditions: Partly cloudy"
      }
    ],
    "isError": false
  }
}
```

The client triggered it by sending `name` and `arguments`, shown here without the mandatory `_meta` fields:

```json
{"jsonrpc": "2.0", "id": 2, "method": "tools/call", "params": {"name": "get_weather", "arguments": {"location": "New York"}}}
```

Invocation of any MCP tool uses this method, `tools/call`.